A radio station's audio server sits behind an office router with no public address. The developer who wants an agent to rename and tag recordings on it has started reading about port forwarding and tunnels so that Anthropic can reach the machine.

None of that is required for a self-hosted sandbox in Claude Managed Agents, which is an environment with `config.type: "self_hosted"` whose tools execute on the developer's own infrastructure. Connectivity is outbound-only. A worker process on the audio server long-polls Anthropic's work queue, opening the connection from the inside and waiting for work to arrive. Anthropic never dials into the station's network.

He leaves inbound ports closed, makes sure that the server can make outbound connections to Anthropic, and starts the worker with the SDK's `EnvironmentWorker.run()` or the CLI command `ant beta:worker poll`.